`dd-checklist` is a slash command in the private-equity vertical plugin of Claude for Financial Services, Anthropic's GitHub repository anthropics/financial-services. It is defined in the file `plugins/vertical-plugins/private-equity/commands/dd-checklist.md`, and its stated purpose is to generate a due diligence checklist. The file's front matter gives that purpose in its `description` field:

```
---
description: Generate a due diligence checklist
argument-hint: "[company name]"
---
```